Which value wins when a header is set both on the client and on one call in the Anthropic Go SDK? The per-call value does, for that request. A client built with a custom header attaches it to everything it sends, so a batch job and a chat handler sharing that client both carry it. If the chat handler repeats the header name on its own `client.Messages.New()` call, its value replaces the default there. Both settings come from one function, `option.WithHeader`.

```go
// msgParams is an anthropic.MessageNewParams value
client := anthropic.NewClient(option.WithHeader("X-Some-Header", "default"))
client.Messages.New(ctx, msgParams, option.WithHeader("X-Some-Header", "chat"))
```